**Troubleshooting: sign-in problems in Claude Desktop third-party (3P) deployments**

These entries cover third-party deployments of Claude Desktop, which administrators control with managed configuration keys. Each one names the release that addressed the symptom, so start by checking which version the affected computer runs.

**Bedrock SSO sign-in fails behind a corporate proxy.** Proxies that intercept secure traffic caused Bedrock single sign-on (SSO) to fail. Claude Desktop v1.11187.4 (2026-06-05) fixed this, so update any computer on an older build.

**Bedrock asks for a new sign-in every hour.** Expired SSO tokens prompted the user to sign in again hourly when they should have refreshed automatically. The fix shipped in the same release, v1.11187.4.

**A resumed Bedrock session fails on its first message.** This was the third Bedrock problem corrected in v1.11187.4.

**Vertex AI users choose the wrong Google account.** Set the `inferenceVertexOAuthLoginHint` managed configuration key, which v1.12603.1 (2026-06-11) added. It pre-fills the Google account chooser at Vertex AI sign-in, so that people whose organization is federated to a third-party identity provider arrive at the correct account without picking it.

**A deprecation warning appears in the logs for gateway authentication.** Look for `inferenceGatewayAuthScheme` set to `"sso"`. Version 1.12603.1 deprecated that value. According to that release, such configurations continued to work, and they logged the warning. The replacement uses a different key:

| | Key | Value |
|---|---|---|
| Deprecated | `inferenceGatewayAuthScheme` | `"sso"` |
| Preferred | `inferenceCredentialKind` | `"interactive"` |